# Glossary: the vocabulary of server-side refusal fallbacks in the Claude API

**Decline.** A model's refusal of a request on policy grounds.

**Server-side refusal fallback.** A beta Claude API feature for Claude Fable 5.2 (`claude-fable-5-2`), enabled by the `fallbacks` request parameter. After a decline, the API re-runs the same request on the fallback model inside the same call. Nothing happens automatically: a request that omits `fallbacks` simply stops when it is refused. Code for `claude-fable-5-2` should include the parameter by default.

**Rescue.** The fallback model's run after a decline. It is charged at the fallback model's own rates, and the API applies cache repricing automatically. The decline is charged separately: a mid-stream decline costs normal rates, while a decline before any output follows the rules in Anthropic's documentation under "How refusals are billed".

**Switch point.** The place where one model gave way to another. Each model that ran and declined during the turn leaves one `fallback` block in `response.content`. With the TypeScript SDK, narrow the block by type, then read the declining model from `from.model` and the continuing model from `to.model`:

```typescript
for (const block of response.content) {
  if (block.type === "fallback") {
    console.log(`${block.from.model} declined; ${block.to.model} continued`);
  }
}
```

**Served-by signal.** An entry with type `fallback_message` in `response.usage.iterations`. It shows that a fallback ran.

**Sticky turn.** A turn that carries no `fallback` block even though the served-by signal covers it. A scan of `response.content` finds nothing on such a turn, so code that must recognize every fallback turn has to look at `usage.iterations`.